# Glossary: terms for tracing Managed Agents with OpenTelemetry

**Span.** A record of one operation, such as a request or a tool run. Spans nest to form a trace, which you view in an observability platform.

**SDK tracing.** Spans that the Anthropic SDK emits inside your own application and that your OpenTelemetry exporter sends onward. For Managed Agents, this half of the picture follows the requests that your code sends.

**API tracing.** The other half of the picture. Its subject is the Managed Agents session and what the agent does during it. When the agent makes a model request, or uses a tool that the API runs on its behalf, that work belongs to API tracing rather than to the SDK.

**Session tool runner.** The SDK component that runs tools for a Managed Agents session. In the Python, TypeScript, and Go SDKs, each tool that it runs is traced as part of SDK tracing. The SDKs for other languages are not named for this kind of span.

**Self-hosted sandbox.** A Managed Agents setup in which your sandbox runs the agent's tools. Because the tools run on your side, their spans come from the SDK instead of the API.

**Environment worker.** The SDK component that runs tools in a self-hosted sandbox. The worker in the Python, TypeScript, and Go SDKs emits a span for every tool it runs and every request it sends. To receive these spans, set up SDK tracing in the worker's process and let the sandbox reach your observability platform or OpenTelemetry Collector over the network.

**`anthropic.environment.work`.** The span under which the environment worker groups its spans. There is one for each work item.